Financial Analysis, a Claude marketplace plugin, shows sample prompts on its listing, including two for building models. Under the label DCF Model, the example reads "Build a discounted cash flow model for Tesla with a 5-year projection". Under LBO Model, where LBO means leveraged buyout, it reads "Structure an LBO for a $2B enterprise software company at 6x EBITDA". The first names a specific company and a projection period, while the second gives a company size, a sector and a multiple.